Sofia manages channel sales tooling for a Zoom partner. Her reps want to log new opportunities with Zoom from inside their own system, edit them later, and choose from the campaigns an opportunity can be tied to. She looks for a permission with "update" in it for the editing step.

For deal registration in Zoom Commerce, the Zoom plugin's granular scopes reference (in Anthropic's knowledge-work-plugins repository) lists just two OAuth scopes. `zoom_commerce:write:deal_registration:admin` is used both to create a new deal registration for a partner and to update an existing one. `zoom_commerce:read:deal_registration:admin` covers the three lookups: getting a registration's details, getting all valid registrations for a partner, and retrieving the valid Zoom Campaigns that a registration can be associated with. Sofia's edit form uses the write scope, and her campaign picker uses the read scope.